**Two checks before shipping a request that reasons**

Before releasing a Claude API feature that relies on Claude's reasoning, a developer should know whether the chosen model returns readable reasoning text unprompted and whether the request fits the restrictions that come with reasoning. The first answer changes from model to model, and on many models the blocks arrive signed but textless because `"omitted"` is the starting value of `display`. These two matters, display defaults and the limits that apply with thinking, are both part of thinking configuration.